**Q: After about forty turns, my research agent rewrites turns 1 through 20 as a short recap and keeps the rest verbatim. Any reason to stop doing that on Claude Fable 5.1?**

Two reasons. First, summarizing older turns in place fails the Claude API's prefix check, which lets a thinking block through only when the system prompt, tools, and all earlier messages are unchanged. The thinking blocks in the turns you kept now follow rewritten messages. Second, the rewrite invalidates the prompt cache from the changed point onward.

Hand the trimming to the server. Server-side compaction or context editing can shrink a long Claude Fable 5.1 conversation while your client keeps an append-only history, adding new turns and never altering the ones it has already sent.